**Zoom Video SDK UI Toolkit architecture**

The Zoom Video SDK UI Toolkit runs inside a web application's frontend, which may be React, Vue, Angular or vanilla JS. In the architecture laid out by the Zoom plugin for Claude, the toolkit holds two parts. One is a set of pre-built UI components: the video grid/gallery, control bar, chat panel, participants list and settings panel. The other is the Zoom Video SDK, the underlying engine, which handles WebRTC, media processing and session management.